**NodeLocal DNSCache, LocalDNS on AKS and `closed` mode**

NodeLocal DNSCache and LocalDNS on Azure Kubernetes Service (AKS) are DNS servers on a node. With self-hosted Claude Managed Agents on any Kubernetes cluster, a sandbox pod in `egress.mode: closed` won't start if it can reach a DNS server on its node. Turn the feature off to fix this, noting that NodeLocal DNSCache can also answer at the cluster DNS address. Afterward, update any `gke.dns` value in `cma-values.yaml` to match the new setup.